# Self-check quiz: shared state and open calls with Managed Agents async tools

Every question assumes a Claude Managed Agents session created with async tools in a cloud environment. The agent starts scripts that make tool calls, and it keeps working while they run.

**1. Two scripts on one thread each call `bash`. Do the commands run side by side?**
Don't assume so. The scripts of a thread share its shell, so one call can wait until the running one ends.

**2. Script A exports `BUILD_DIR`. Will script B see it?**
It might. Environment variables and the working directory can carry over between calls, even across scripts. The shell can also restart at any moment, so the value may be gone and code shouldn't depend on it.

**3. A person allows `make release` after ten minutes. What did they approve?**
Only the call's input. Other calls may have altered files, the working directory or shell variables in the meantime. The agent may also have released by another path, and the allowed call can start while an earlier one still waits.

**4. You remove a tool from the primary thread's agent while a call to it waits. Does the script end?**
No. The server closes the waiting call and the script continues. Calls also close when the server ends their script, for example when the agent ends it or at a `user.interrupt`, which ends every script on the threads it reaches.

**5. You send a message and see no `agent.message`. Is something broken?**
Not necessarily. The agent may answer before or after open calls end, or only once a script gives output. Text in a response that also starts or waits for a script might produce no `agent.message` at all. A message that asks for a report raises the odds of getting one.